`config`, inside the `server` block you already have, is where the email settings go when self-hosted Claude Managed Agents runs on Kubernetes. Put the `mail` settings and `console.url` there, and don't create another `server` block for them. Helm handles two blocks of the same name by keeping only the later one, and it raises no error to tell you that the earlier one was dropped.